**Hi! I joined the company's Claude Platform organization yesterday as a regular user. The team has a workspace called "support-bot" and I'm not in it. Do I add myself, or just make my own?**

Neither is open to you. Creating workspaces is reserved for organization admins, and members with the organization user or developer role have to be added to a workspace by an admin. Joining the organization doesn't place you in "support-bot" automatically; users and developers are explicitly added to each additional workspace. Ask an admin to add you and tell them which workspace role you need, for example Workspace Developer if you'll create API keys and call the API.